A Slack thread with @Claude holds on to its starting configuration for as long as it exists, so an edit to profiles, plugins, repos or instructions will not show up in a thread that was already open. Picking up the new settings requires starting a fresh Slack thread. The rule behind this, "Config changes apply to new sessions only," is listed among the best practices of `config-guide`, a skill in Anthropic's claude-tag-troubleshoot Claude Code plugin.